The tool-use contract on the Claude API splits responsibility between two parties. The application declares which operations are available and what shape their inputs and outputs take. Claude decides when an operation is needed and how to call it. The call is only a structured request, because the model never runs anything on its own. The application's code, or Anthropic's servers, performs the operation, and the result flows back into the conversation.